**Storing and plotting per-spot cell type proportions**

To view deconvolution results in their spatial layout, Anthropic's bio-research plugin keeps each cell type's proportion in a `prop_{cell type}` column of `adata_spatial.obs`, which squidpy's `sq.pl.spatial_scatter` then uses as its `color` values. The cell type names are taken from the single-cell reference, `adata_sc.obs['cell_type']`. In the plugin's scvi-tools skill, the numbers come from calling `get_proportions()` on the trained DestVI model, `spatial_model`.

```python
proportions = spatial_model.get_proportions()

for ct in adata_sc.obs['cell_type'].unique():
    adata_spatial.obs[f'prop_{ct}'] = proportions[ct]
```